# In-app cloud sign-in and credentials on the computer

With an Enterprise Admin Console connection, Claude Code can use in-app Google, Workforce Identity, or Entra ID sign-in. Certain variables in a computer's managed settings turn this off for that computer. Claude Code then neither uses nor offers the in-app sign-in, and it signs model requests with the credentials on the computer, such as the file that `GOOGLE_APPLICATION_CREDENTIALS` names. The **Managed settings (remote)** row of `/status` names the variable and reports `your organization's sign-in to its cloud provider is not used`.

Which variables count depends on the provider and on the base URL on the console's **Connection** page.

**Google Cloud's Agent Platform.** While **Vertex AI base URL** is empty or Google's own service address, these variables stop the in-app sign-in: `GOOGLE_APPLICATION_CREDENTIALS`, `GCE_METADATA_HOST`, `GCE_METADATA_IP`, and `METADATA_SERVER_DETECTION` set to `assume-present`. With any other base URL, `METADATA_SERVER_DETECTION` no longer stops it. The other three are then treated as cloud credentials that keep Claude Code from using the console connection.

**Microsoft Foundry.** While **Azure AI Foundry base URL** is empty, any of these variables stops in-app Entra ID sign-in:

- `ANTHROPIC_FOUNDRY_API_KEY`, `ANTHROPIC_FOUNDRY_AUTH_TOKEN`
- `AZURE_CLIENT_SECRET`, `AZURE_CLIENT_CERTIFICATE_PATH`, `AZURE_FEDERATED_TOKEN_FILE`, `AZURE_PASSWORD`
- `AZURE_CONFIG_DIR`, `AZD_CONFIG_DIR`
- `IDENTITY_ENDPOINT`, `MSI_ENDPOINT`, `AZURE_POD_IDENTITY_AUTHORITY_HOST`
- `AZURE_CLIENT_ID`, `AZURE_AUTHORITY_HOST`, `AZURE_TOKEN_CREDENTIALS`

Once the field holds a base URL, the three variables on the last line don't stop the sign-in. The rest count as cloud credentials that keep Claude Code from using the console connection.

Both providers follow the same pattern. With an empty base URL, a listed variable replaces the in-app sign-in. With a base URL that isn't the provider's own service address, most of the listed variables block the connection itself.